Under 6 hours per model change is how quickly one team's evaluation system returns its signals on quality, cost, latency, errors and tokens, by the account in a conference session description. Real user projects were the material for building the system, which is driven by rubrics and can be replayed. The claim comes from the description of Descript's talk at Code w/ Claude 2026, "Evals for subjective, stateful agents."